Authors who want a Claude Code slash command to collect feedback from the user and base decisions on it can have the command call AskUserQuestion, a tool that puts questions with selectable options to the user. Anthropic documents how to build such commands in `interactive-commands.md`, a reference file headed "Interactive Command Patterns". That file belongs to the command-development skill, part of the plugin-dev plugin in the anthropics/claude-plugins-official repository on GitHub.